Over a year, Luis has talked through menu ideas, supplier emails and recipe costings with Claude for his food truck. He is closing this Claude account to start over under the business's new email address, and he figures he can look up the old conversations whenever he needs them.

He won't be able to. Deleting a Claude account is permanent, and saved chats are no longer accessible afterward. For anyone who wishes to keep their data, the recommendation is to export it before deleting the account; the Claude Help Center article "How can I export my Claude data?" gives the steps. Once Luis has the export, has cancelled any Pro or Max plan and has had his phone number unlinked, he can go to Settings > Account and click "Delete Account."